Inside a Go tool handler, you build the content blocks yourself, and those blocks are where prompt caching for tool output gets switched on. The wrapper around them, the outer `tool_result` block, is out of reach: the Claude API's Go tool runner (beta), which executes tools and returns their results to Claude, has no hook to modify it. On a returned text block, `cache_control` is set through the `CacheControl` field. In this snippet, `report` is the tool's output string.

```go
block := &anthropic.BetaTextBlockParam{
	Text:         report,
	CacheControl: anthropic.NewBetaCacheControlEphemeralParam(),
}
return anthropic.BetaToolResultBlockParamContentUnion{OfText: block}, nil
```